**Can we keep the old certificate authority, the current one and next quarter's all registered on our Claude Enterprise MCP tunnel at once?**

No. An MCP tunnel holds two certificate authorities (CAs) at most, so a third fits only after one is revoked. Choose carefully which one goes, because revocation has no grace period: requests fail immediately on every install that still uses the revoked CA. Those requests keep failing until an Owner (an Owner or Primary Owner of your claude.ai organization) adds that CA to the tunnel again, or until you replace the CA on the affected install. Before anything is revoked, have the person who runs the tunnel stack confirm that no install depends on that CA.